An organization looking through the Claude Marketplace for a place to deploy apps made with Claude will find an entry filed as a deployment platform and marked "Powered by Claude". That entry is Netlify Enterprise. In the words of the listing, the underlying product, Netlify, is a unified and secure platform on which apps are both built and deployed.